A user profile on Claude Platform is a record that lets Anthropic distinguish one end customer's Claude API requests from the developer's own requests and from those of other customers. The end customer can be a person or a company. User profiles matter when end customers use Claude through a developer's product or platform, since every one of their requests reaches Anthropic under the developer's organization.